`small-business/shared/personal-data.md`, the personal-data file in Anthropic's small-business plugin, covers the case where a business owner asks for a never-reproduced field anyway, such as a Social Security number or a date of birth. It tells Claude to say that the plugin does not reproduce the field and to point the owner to the source system, where the field sits under its own access controls. The file specifies the length and tone: "One line, no lecture."